The `multiagent_20261001` type in Claude Managed Agents (beta, not available on Amazon Bedrock) enables both `subagents` and `workflows` by default. Each of those two settings also has `inline_agents` enabled. `inline_agents` is the setting for agents that the session's agent or a workflow defines itself. This block in the agent's definition relies on those defaults:

```json
{
  "multiagent": { "type": "multiagent_20261001" }
}
```